**`apiKeyHelper` and gateway credential variables in Claude Code**

`apiKeyHelper`, like a gateway credential variable, changes which credential Claude Code attaches to its requests. A gateway credential is what a developer holds for an organization's LLM gateway, while the provider key stays server-side. For as long as either one is active, requests carry that credential instead of the developer's claude.ai subscription login. Because the subscription isn't used for those requests, its usage limits don't apply to them.